# Rollout checklist: Claude Desktop configuration, v2.110.0 to v2.7032.0

Several managed settings depend on the oldest Claude Desktop release still in the fleet. This checklist orders them by version.

**While any device is older than v2.110.0 (2026-09-15)**

- Keep `orgPluginSettings` in step with every `managedMcpServers` entry whose `transport` is `policy-only`. That value applies a `toolPolicy` to a plugin-provided MCP server of the same `name`, with no connection or launch, and it wins over `orgPluginSettings` in Chat, Cowork and Code. Older devices discard the entry, list it under Configuration parse errors in the diagnostic report, and use `orgPluginSettings`.
- Do not deploy a list consisting solely of `policy-only` entries. Older devices cannot read it and drop user-added and `.mcp.json` servers from Code sessions.

**From v2.2553.0 (2026-09-17)**

- Decide on the built-in browser. The release added `builtinBrowserEnabled`, `builtinBrowserDefaultDomainPolicy` (`allow` or `block`), `builtinBrowserAllowedDomains` and `builtinBrowserBlockedDomains`. In JSON they are `enabled`, `defaultDomainPolicy`, `allowedDomains` and `blockedDomains` under `builtinBrowser`.

**From v2.7032.0 (2026-09-22)**

- Consider `disableLocalConfigCache`, which limits what is kept on disk to the organization ID and restrictions. Only the Claude admin console can set it.

**Once every desktop is on v2.7032.0 or later**

- Retire the deprecated gateway sign-in spellings. `inferenceGatewayOidc` gives way to `inferenceIdpOidc` with `inferenceCredentialKind: "external-idp"`, and `inferenceGatewayOidcAuthFlow` gives way to `inferenceIdpAuthFlow` with `inferenceIdpOidc`.
- Replace `inferenceCredentialKind: "interactive"` with `"external-idp"` where it is paired with `inferenceGatewayOidc`. These releases already interpret the pair as `"external-idp"`.
- This step has no deadline: the deprecation came without an end date, and the original spellings still work.